When only a project document's metadata is wanted, with no content body, the Claude Compliance API provides a GET route that ends in `/metadata`. Dropping that suffix gives Get project document content, which returns detailed information for the document. Deleting the document for compliance purposes uses that shorter route with the DELETE method. All three operations identify the document by `{document_id}`:

```
GET /v1/compliance/apps/projects/documents/{document_id}/metadata
GET /v1/compliance/apps/projects/documents/{document_id}
DELETE /v1/compliance/apps/projects/documents/{document_id}
```